**I want to launch a separate sandbox for every session, not run tools in my polling process. Which SDK helper is that?**

Use the work poller: `work.poller()` in Python, `new WorkPoller()` in TypeScript, or `environments.NewWorkPoller()` in Go. It polls the work queue of your self-hosted Claude Managed Agents (beta) environment and gives you each claimed session, leaving the handling to you.

Those three SDKs offer two more helpers. `EnvironmentWorker` covers polling, setup, and tool runs end to end, and suits most cases. The session tool runner, `client.beta.sessions.events.tool_runner()`, takes a session ID and a tool list and runs tool calls for that one session, which fits when the work is already claimed. In TypeScript it is `client.beta.sessions.events.toolRunner()`, and in Go `client.Beta.Sessions.Events.NewToolRunner()`.